An academic investigator is planning her year after a trial closes and wants to know when the main paper is due and whether the company can hold it up. The publication policy in the clinical-trial-protocol skill, in Anthropic's life-sciences repository, sets a target of 12 months from study completion for the primary manuscript. Exploratory analyses and subgroup analyses go into secondary manuscripts, and results are also presented at scientific meetings, orally or as posters. The sponsor reviews the manuscript to ensure accuracy and to protect confidential information. The skill leaves the review period as a placeholder, "[X] days," and gives 30-60 days as an example. The sponsor may also request delays for patent filing or confidentiality, so her schedule should leave room for both the review and a possible delay.